RingCentral Chat is a plugin listed in the Claude marketplace. It connects Claude to RingCentral Team Chat so that a user can stay on top of team communications and collaborate from within Claude. According to its listing, the connection is meant to streamline daily workplace communication, team management and workspace organization without the user having to switch tabs. The integration is currently in Beta.